The Candid connector links Claude to Candid's nonprofit and philanthropic data. Through it, Claude can reach a database of 1.9M+ nonprofits and foundations, Candid's expert knowledge resources, and the Philanthropy Classification System taxonomy. Its main uses are organizational research, grant discovery, and sector analysis. The integration relies on Claude's ability to use remote connectors. It is currently in beta with core functionality available, and it is open to users on paid Claude plans.